# Worked example: repairing a Claude Code cloud scheduled task that won't start

Priya uses a Claude Code cloud scheduled task for a recurring dependency review. Cloud scheduled tasks automate work on a schedule, via API call, or in response to GitHub events, and hers uses a schedule. One morning she finds that a run failed to start. New cloud sessions in the same environment also hang on the setup script step.

Her environment's setup script calls two of her project's helper scripts:

```bash
until ./scripts/install-api.sh; do sleep 60; done
./scripts/install-web.sh
```

The hang points to the time limit. A setup script has roughly five minutes to build the environment cache, and a script that stalls is likely exceeding it. Priya sees two problems. The retry loop sleeps for a minute at a time, and a stalled retry loop counts against the budget. The two installs don't depend on each other, yet the second waits for the first. She removes the loop and runs both in parallel, with `&` after each and a final `wait`:

```bash
./scripts/install-api.sh &
./scripts/install-web.sh &
wait
```

Next the script has to run again. For an ordinary session she would start a new session. Because what failed to start was a scheduled task run, she opens the task's detail page and clicks **Run now** instead.

Priya also wants to monitor her cloud sessions from her phone. In the Claude Code CLI she types `/mobile` and scans the QR code for claude.ai/mobile, which opens the right app store for her phone. The Claude mobile app is available for both iOS and Android.